Imagine an eval of a Claude app where one call still returns an API error after its retries, and the runner saves a zero for it among the scores. Two things go wrong. The model is blamed for an infrastructure fault, and later restarts never retry the case, because resume treats its case-and-repetition slot as done. The `/claude-api build-eval` workflow prevents both with one rule: attempts lacking scorable output are logged in the `errors.jsonl` sidecar and are kept out of `results.jsonl` entirely.